**Q: My understanding is that Brand Voice's skills only run when I type a slash command, and that "agents" is just another word for skills. Correct?**

Neither part holds. Tribe AI's Brand Voice plugin for Claude Cowork separates three kinds of components. Skills provide domain knowledge and orchestrate workflows, and they activate automatically based on user intent. Commands, such as `/brand-voice:enforce-voice`, are explicit user entry points that trigger the skill workflows, so typing one is a way to start a skill but not the only way. Agents have a distinct role: they handle the heavy autonomous work of searching platforms, analyzing documents, parsing transcripts, generating content and validating quality.